**Real desktop, not a sandbox**

When Claude clicks or types in an app you approved from the Claude Code CLI, the action happens on your real Mac desktop. The isolation of the sandboxed Bash tool does not describe this situation, because computer use has a different trust boundary. There are checks: each action is reviewed by Claude, and possible prompt injection coming from content on screen gets flagged. Those checks don't make it a sandbox. The computer use safety guide (https://support.claude.com/en/articles/14128542) covers safe practice. Team and Enterprise plans have the feature in public beta.